**`task_budget.remaining`: the client's history handling decides**

`task_budget.remaining` is the optional field that carries unspent tokens forward in a Claude task budget, an advisory allowance for one agentic loop (beta, header `task-budgets-2026-03-13`, on supported models such as `claude-opus-5-6`). Whether a request needs it comes down to what your code does with the message history. Omit it when every request resends the whole uncompacted conversation, because the server tracks the countdown itself. Include it when your code summarizes or rewrites earlier messages. Decrementing the field while still resending full history under-reports the budget, so the model finishes earlier than the budget allows.